The file `memory-seed/postmortem-conventions.md`, part of the "Ship Your First Managed Agent" workshop sample in the anthropics/cwc-workshops GitHub repository, includes a rule for action items, the tasks listed in a postmortem written after an incident. It states: "Every action item has an owner team and a priority." Both are required for each item, and the owner that the rule asks for is a team. The convention applies to the workshop's fictional e-commerce on-call scenario.